# Worked example: filling a three-product grid

An owner using the social-content-engine skill from Anthropic's small-business plugin (GitHub repository anthropics/knowledge-work-plugins) wants a design that shows three Shopify products. Product grids and carousels have one image slot per product, so the skill tells Claude to enumerate the slots individually and map each one to a specific product before generating anything.

Each slot needs an asset ID, the value Canva returns for an uploaded image. To obtain one, Claude uploads the photo from its Shopify image URL, polls the upload job until it succeeds, and records the ID that is returned. The step matters because an autofill image field accepts only that ID.

The skill's own example of the mapping looks like this:

```
Slot Product1_Image → "18k BTU Mini-Split"  → asset_id confirmed
Slot Product2_Image → "Smart Thermostat"    → asset_id confirmed
Slot Product3_Image → —                     → MISSING, ask the owner
```

The first two slots are ready. Each has a named product and a confirmed `asset_id`. The third has neither, so it is marked missing and the question goes to the owner.

One way to close the gap would be to place the mini-split or thermostat photo in `Product3_Image` a second time. The skill forbids filling a slot with a repeated photo without asking the owner. It explains: "Three identical tiles in a 'three products' grid reads as a mistake, because it is one."